# Architecture decision record: bug-fix agent moves from Claude Opus 5.6 to Claude Sonnet 5.6

**Context.** An internal agent reads a failing test, calls tools, and proposes a small patch. It runs on Claude Opus 5.6 through the Claude API and uses about 200 million input tokens and 20 million output tokens a month.

**Decision.** Trial the agent on Claude Sonnet 5.6.

**Fit.** Claude Sonnet 5.6 is built for well-scoped coding, agent, and enterprise workloads. Bug fixes, targeted code generation, and agentic tool use are among its typical uses, and together they describe this agent.

**What stays the same.** Both models have a 1M-token context window, 128K max output, adaptive thinking that is always on, `medium` default effort, and an October 2026 reliable knowledge cutoff.

**What changes.**

| | Claude Opus 5.6 | Claude Sonnet 5.6 |
| :-- | :-- | :-- |
| Input per million tokens | $4 | $2 |
| Output per million tokens | $20 | $10 |
| Monthly cost at base price | $1,200 | $600 |
| Comparative latency | Moderate | Fast |

The monthly row assumes that token volumes hold steady after the switch.

**Risk.** "Fast" ranks Claude Sonnet 5.6 against the rest of the current lineup and promises no response time. Prompt length, output length, and thinking effort all affect actual latency, so the trial will time real tickets.

**Rollout.** Step one asks Claude for a list of breakages with no code edits:

```text
/claude-api list what breaks moving to claude-sonnet-5-6. Don’t edit code.
```

Step two, after the list is reviewed, has Claude perform the migration:

```text
/claude-api migrate this project to claude-sonnet-5-6
```